**Google Cloud seems to offer Claude in two forms. Which one falls outside Anthropic's HIPAA readiness, and what else external is excluded?**

Claude Models on Google Cloud (Google managed) is the excluded one. It and Amazon Bedrock are partner-operated platforms where the cloud provider is the data processor, so Anthropic's HIPAA readiness doesn't cover them, and you should consult those platforms' own compliance documentation. Claude Models on Google Cloud (Anthropic managed) is different: HIPAA readiness, Anthropic's arrangement for handling protected health information (PHI), applies to the eligible features it supports, subject to its own requirements and setup.

Third-party integrations are also excluded. Data processed by external tools or services connected to your application isn't covered by Anthropic's HIPAA readiness.